# One endpoint, three addresses: Create External Key

An external key config is a record, owned by an organization, that identifies a key held in a KMS provider (AWS, GCP or Azure). Workspaces attach to a config so that their data is encrypted under it. The Claude API creates one through the beta endpoint Create External Key, `POST /v1/organizations/external_keys`.

The endpoint can be reached directly at `api.anthropic.com`, through Claude Platform on AWS, or through Google Cloud (Anthropic managed). Anthropic's example requests for the three carry an identical JSON body. What changes is the URL, the authentication and the workspace header.

**Direct.** The URL is `https://api.anthropic.com/v1/organizations/external_keys`.

**Claude Platform on AWS.** The AWS region is embedded in the hostname, and the path stays as it is:

```
https://aws-external-anthropic.$AWS_REGION.api.aws/v1/organizations/external_keys
```

**Google Cloud (Anthropic managed).** The hostname is fixed, and a prefix names the project and the location `global`. The Claude API path follows `claudeOrganization/invoke`:

```
https://claude.googleapis.com/v1/projects/$ANTHROPIC_GOOGLE_CLOUD_PROJECT/locations/global/claudeOrganization/invoke/v1/organizations/external_keys
```

Two headers carry over unchanged to both cloud routes: `Content-Type: application/json` and `anthropic-version: 2026-10-21`. One header belongs to a single route. The Claude Platform on AWS example names the workspace with `anthropic-workspace-id: $ANTHROPIC_AWS_WORKSPACE_ID`, whereas neither the `api.anthropic.com` example nor the Google Cloud (Anthropic managed) example sends it.

The two cloud URLs therefore vary in different places: the AWS address varies by region in the host, and the Google Cloud address varies by project in the path.